**Incognito chats in Claude**

An incognito chat is a Claude conversation that is saved neither to Claude's memory nor to the user's chat history. It is available on all plans: Free, Pro, Max, Ultra, Team and Enterprise. To open one, start a chat outside of a project and click the ghost icon in the upper right corner. Closing the incognito chat lets Claude start remembering conversations again. In Team and Enterprise organizations, owners can still obtain incognito chats through data exports, and existing data retention policies apply, with retention of at least 30 days for safety purposes.